# Worked example: an advisor allowlist in Python for Claude Haiku 4.5

A service uses Claude Haiku 4.5 as its executor and lets operators pick the advisor, the higher-intelligence model that the executor consults through the beta advisor tool on the Messages API. An invalid executor and advisor pair returns a `400 invalid_request_error` that names the pair, so the service checks the choice before sending a request.

```python
HAIKU_4_5_ADVISORS = {
    "claude-mythos-5-2", "claude-mythos-5-1", "claude-mythos-5",
    "claude-fable-5-2", "claude-fable-5-1", "claude-fable-5",
    "claude-opus-5-6", "claude-opus-5-5", "claude-opus-5",
    "claude-opus-4-8", "claude-opus-4-7", "claude-opus-4-6",
    "claude-sonnet-5-6", "claude-sonnet-5-5", "claude-sonnet-5",
    "claude-sonnet-4-6",
    "claude-haiku-5-5",
}

def advisor_allowed(advisor: str, on_aws: bool) -> bool:
    if on_aws and advisor.startswith("claude-mythos"):
        return False
    return advisor in HAIKU_4_5_ADVISORS
```

The set holds all 17 advisors that a Claude Haiku 4.5 executor accepts: three Mythos models, three Fable models, six Opus models, four Sonnet models and one Haiku model. That single Haiku entry is Claude Haiku 5.5. The ID `claude-haiku-4-5-20251001` is absent because Claude Haiku 4.5 cannot act as its own advisor.

The `on_aws` branch reflects a platform difference. The Claude API lists Claude Mythos 5.2, Mythos 5.1, Mythos 5 and Mythos Preview for the advisor feature on both the Messages API and Managed Agents. Claude Platform on AWS lists no Mythos model on either one. Claude Mythos Preview stays out of the set on every platform, because it is not among the advisors that Claude Haiku 4.5 accepts.

This function does not check data retention. A Covered Model such as `claude-opus-5-6` passes the check, yet its requests fail unless the organization or workspace meets the model's retention requirement.